New naming conventions arrived at an airline crew-scheduling tool, and one Claude service account no longer matches them. A federation rule targets that account, so the engineer wants the rule updated before the old account goes away.

In the Anthropic Terraform provider, a new name replaces the service account. To control the order, add this to the account's resource:

```hcl
lifecycle { create_before_destroy = true }
```

With that setting, Terraform creates the new account and updates the federation rule first, and archives the old account afterward. The rename itself then takes three applies:

1. Set `deletion_protection = false` on the service account, and apply that change alone.
2. Edit the account's name, and apply.
3. Return to `deletion_protection = true`, and apply.